**I planned to run image analysis on screenshots that arrive with the `prompt` event in Inference hooks. Will the pixels be there?**

They won't. Prompt and tool call frames, the payloads that Inference hooks send to a Claude Enterprise organization's AI security server for those two events, never hold raw image bytes or raw file bytes. What you get from an attachment is the text extracted from it.

Besides that extracted text, the frames carry message text along with tool calls and their results. System prompts are never included. A whole file is available only through a different route: a file frame from file checks, which are in beta, cover only some uploads on claude.ai, and include the file only if an Owner turns on **Send file content**.